**Q: What gets checked before the Brand Voice plugin shows me the guidelines? Are there minimums?**

There are. Before presenting, the guideline-generation skill in Tribe AI's Brand Voice plugin for Claude Cowork verifies the guidelines through the quality-assurance agent, defined in `agents/quality-assurance.md`. The checklist requires:

- All major sections populated, including Brand Personality and Content Examples if sources support them.
- At least 3 voice attributes with evidence.
- 4+ rows in the "We Are / We Are Not" table, which pairs brand attributes with their counters.
- At least 3 contexts covered in the tone matrix, which rates formality, energy and technical depth.
- Confidence scores assigned per section.
- Source attribution for all extracted elements.
- No PII (personally identifiable information) exposed.
- Recommendations included in the open questions.